**How to add a handoff contract to Claude for Manufacturing**

In the Claude for Manufacturing plugin (repository anthropics/claude-plugins-official), a handoff contract is a file in `plugins/claude-for-manufacturing/shared/contracts/` that defines the data one skill emits and another consumes. The plugin is a reference implementation that is not actively maintained and does not accept contributions. These steps follow its rules for writing a new contract.

1. **Confirm that one is needed.** The trigger is that one skill's structured output becomes another skill's declared input.

2. **Write it first.** The contract comes before either the producing or the consuming side. The README's reasoning is that defining a handoff after both sides are built means one of them is wrong.

3. **Describe every field three ways.** Give each a type, a source and a missing behavior. The missing behavior says what the consumer does when the field is absent, and only Required, Degrades and Optional are permitted.

4. **Attach units to the numbers.** Counts need a unit of measure and money needs a currency code. Adding figures across two units does not produce a total, so no bare number may stand where the unit could vary.

5. **Include the site.** Every contract carries the site it belongs to. Shift boundaries, vocabulary and capability are all site-scoped, and a payload stripped of its site can be read against a different plant's configuration. The onboarding skill's `reference/config-profile.md` is structured to prevent that same failure.

6. **Add a worked example.** A field table alone does not make a shape mismatch obvious to a reader, and the example does.